# Troubleshooting Claude Code startup on Google Cloud's Agent Platform

These entries apply to Claude Code connected to Google Cloud's Agent Platform, formerly Vertex AI. Pinning means setting an `ANTHROPIC_DEFAULT_*_MODEL` environment variable to a specific Agent Platform model ID.

## `/status` has no `API provider` line

**Cause:** the environment variables are not reaching the Claude Code process.

**Fix:** check that they are exported in the same shell where you ran `claude`, or define them in the `env` block of your settings file:

```json
{
  "env": {
    "ANTHROPIC_VERTEX_PROJECT_ID": "your-project-id"
  }
}
```

In a working setup, `/status` reports `Google Vertex AI` as the provider, and its `GCP project`, `Default region` and `Model` lines give the project ID, the region and the model that was resolved.

## A notice appears at startup and the session uses an older model

**Cause:** nothing is pinned, and the default model is not available in your project. Claude Code runs that session on an earlier model version. When no Opus version is available, it uses a Sonnet model.

**Fix:** enable the model named in the notice, or pin a version of that model. For an Opus model, a pin looks like this:

```bash
export ANTHROPIC_DEFAULT_OPUS_MODEL='claude-opus-4-8'
```

## Requests fail on the default model

**Cause:** one possibility is that nothing is pinned and the project has no quota for the default model.

**Fix:** raise the quota, or pin a model version. Requests can keep failing until one of the two is done.